The Unify plugin for Claude, which the Claude marketplace lists as a way to run outbound sales end to end, includes four sequence tools and three task tools. Three of the sequence tools are named for sequence enrollments, and the fourth for deleting a sequence itself. The task tools create, complete and delete tasks.

```
create_sequence_enrollment
get_sequence_enrollment
delete_sequence_enrollment
delete_sequence

create_task
complete_task
delete_task
```